Claude Code sometimes produces an incorrect result, and the recommended response is to provide the failure back to Claude. In practice that means pasting the error message or the failing test into the conversation. Doing so is far more effective than rephrasing the original request. Anthropic's Claude Code champion kit suggests this advice for any colleague who reports, "It produced an incorrect result."